**Text you didn't type in a Claude Code session during a watch**

After `/ship` opens a pull request, or after you run `/steward` on an open one, Claude keeps checking that pull request from your Claude Code session. This follow-up is called a watch. When a check happens, Claude Code can add a line to the session that you never entered, and you can carry on with whatever you were doing. The line reads either `Claude resuming /loop wakeup` or `/steward --tend`.